**Changing an organization's Compliance Settings in the Claude API**

When an organization wants to modify its Compliance Settings through the Claude API, it sends a POST request to the same path that it would use to read them. One path serves both jobs:

```
GET  /v1/organizations/compliance_settings
POST /v1/organizations/compliance_settings
```

The first line retrieves the settings and the second line updates them. The Claude API reference calls the POST operation Update Compliance Settings.